**Case study: a Go pod and a Java VM under one SPIRE deployment**

A company has two services that call the Claude API through Workload Identity Federation. Each proves its identity with a JWT-SVID, a signed token from SPIRE whose `sub` is a SPIFFE ID.

**Identities.** SPIFFE ID paths are chosen by the operator, and these two follow different common schemes. The Go service runs on Kubernetes with the default from spire-controller-manager's `ClusterSPIFFEID` resource, `spiffe://<trust-domain>/ns/<namespace>/sa/<service-account>`. The Java service runs on a VM and uses `spiffe://<trust-domain>/host/<hostname>/<service>`. Each federation rule's `subject_prefix` mirrors the scheme in that service's registration entry.

**The Go service** skips spiffe-helper. It imports `workloadapi` and `svid/jwtsvid` from `github.com/spiffe/go-spiffe/v2`, along with `github.com/anthropics/anthropic-sdk-go/v2` and its `option` package:

```go
source, err := workloadapi.NewJWTSource(ctx)
if err != nil {
	panic(err)
}
defer source.Close()

provider := func(ctx context.Context) (string, error) {
	svid, err := source.FetchJWTSVID(ctx, jwtsvid.Params{Audience: "https://api.anthropic.com"})
	if err != nil {
		return "", err
	}
	return svid.Marshal(), nil
}

client := anthropic.NewClient(
	option.WithFederationTokenProvider(provider, option.FederationOptions{
		FederationRuleID: os.Getenv("ANTHROPIC_FEDERATION_RULE_ID"),
		OrganizationID:   os.Getenv("ANTHROPIC_ORGANIZATION_ID"),
		ServiceAccountID: os.Getenv("ANTHROPIC_SERVICE_ACCOUNT_ID"),
		WorkspaceID:      os.Getenv("ANTHROPIC_WORKSPACE_ID"),
	}),
)

message, err := client.Messages.New(ctx, anthropic.MessageNewParams{
	Model:     anthropic.ModelClaudeOpus5_6,
	MaxTokens: 1024,
	Messages: []anthropic.MessageParam{
		anthropic.NewUserMessage(anthropic.NewTextBlock("Hello, Claude")),
	},
})
```

**The Java service** cannot copy this pattern, because the Anthropic Java SDK doesn't accept a token provider. It takes the file route recommended for languages other than Python and Go. The JWT-SVID is fetched with a SPIFFE Workload API client or `spire-agent api fetch jwt` and saved to a file, and `ANTHROPIC_IDENTITY_TOKEN_FILE` is set to the file's path. The SDK reads that file on every token exchange.